A newsroom has deployed a digest-writing agent, and the editors want a small control page: hold it over the holidays, resume it in January, trigger it on demand, and look back at earlier executions. The developer builds the page in TypeScript.

Claude Managed Agents (beta) covers these controls with deployments. Python and TypeScript expose `client.beta.deployments.create`, `update`, `pause`, `unpause`, `archive` and `run`. The holiday button calls `pause`, the January button calls `unpause`, and the on-demand button calls `run`.

The history comes from a separate resource, deployment runs, which has `list` and `retrieve`. Its spelling differs by language:

- Python: `client.beta.deployment_runs.list` and `client.beta.deployment_runs.retrieve`
- TypeScript: `client.beta.deploymentRuns.list` and `client.beta.deploymentRuns.retrieve`

The SDK adds `anthropic-beta: managed-agents-2026-04-01` automatically for both resources.